Priya starts Monday as a product designer at a software company. Her team works in Figma, Notion and Linear, and she asks her manager how she gets Claude hooked up to those tools on day one.

Her manager explains that the company uses enterprise-managed authorization, a Claude feature for MCP connectors, which are the links between Claude and services like the three Priya named. Anthropic's Claude changelog states the effect plainly: "People get connector access automatically on first login."

The access arrives automatically because the admins have done the provisioning centrally, through the company's identity provider, the system IT runs to manage sign-in. Okta is the first one supported. For Priya, the step is to log in for the first time. Figma, Notion and Linear are all among the services the feature supports.